A contractor wiring a public library's catalog up to AI agents has finished verifying the incoming sign-in request. The last line of the handler is still blank, because he isn't sure what JSON goes back.

The request holds a workload authorization grant, the short-lived JWT that Anthropic sends on behalf of an agent in Claude Managed Agents (beta, available by request). When all checks pass, the authorization server's success response has this shape:

```json
{
  "access_token": "eyJhbGciOiJSUzI1NiIs...",
  "token_type": "Bearer",
  "expires_in": 300,
  "scope": "tickets:read"
}
```

`access_token` is a bearer token whose audience is limited to the request's `resource` value, and `tickets:read` is only a sample scope. `expires_in` lets Anthropic renew in time. The body contains no refresh token, since Anthropic renews by signing a new grant.